Step 2, Business Model Analysis, in the company research workflow of Anthropic's initiating-coverage skill (repository anthropics/financial-services) begins by mapping revenue streams: what the company sells, how it is priced (subscription, transaction, license, etc.), who pays and what typical deal sizes are. It then examines customer segments, covering enterprise vs. SMB (small and medium-sized business) vs. consumer, industries served, geographic distribution and customer concentration among the top 10 customers.